**I've got a big task with several independent parts. Can Claude Code split it up and work on the pieces at once? I'd also like to run a few unrelated sessions and keep an eye on them together.**

Those are two separate features. For the single large task, you can spawn multiple Claude Code agents that handle different parts simultaneously. One of them acts as the lead agent, which coordinates the work, assigns the subtasks, and merges the results.

For your second need, use background agents. They let you run several full Claude Code sessions in parallel and watch all of them from one screen.